An independent bookkeeper with a Claude Pro plan and a Microsoft 365 mailbox wants Claude beside her client emails, and she has no IT department to set it up.

She can install Claude for Outlook herself; it is available on Pro, Max, Team, and Enterprise plans.

1. Go to the Claude for Outlook listing on Microsoft AppSource: https://marketplace.microsoft.com/en-us/product/office/WA200010724?tab=Overview
2. Select "Get it now" to install.
3. Open Outlook, then open or select an email.
4. Select the Claude button and sign in with the Claude account.

If she finishes the install and sees no Claude button in desktop Outlook, the add-in may simply not have appeared yet, and restarting Outlook is the fix to try. People inside an organization may also need their Microsoft 365 administrator to allow store add-ins or to deploy Claude for Outlook for them.